Week nine on a building site, and the foreman's daily-log assistant on `claude-sonnet-5-5` is overflowing again. It was summarized in week four. The developer wonders whether she must stack two summaries, and whether Claude's reasoning about this week's concrete pour will survive.

She can run compaction again (Claude API, beta header `compact-2026-09-04`). The new compaction block covers the week-four summary and every message that follows it in the compaction request. Turns she leaves out of that request, such as this week's, become the kept turns of the new block.

This week's thinking was produced after the first block was in place, so it is bound to that block. It stays valid through later compactions that meet the conditions: each runs on a model with preserved thinking, kept turns go out unchanged directly after the summarized messages, and `system` and `tools` stay the same.